**I just moved my personal account into our Claude Team org, and Claude can't find a conversation I know we had. Is it gone?**

It may just not be indexed yet. The first time Claude searches your past chats in a new Team or Enterprise organization, it rebuilds its search index, and it might not find everything at first. Searching by chat title works right away, so you can try that yourself. If chats still seem to be missing, sign out, sign back in, and search again. A few chats are excluded from migration altogether: those too large to move, and those in projects on the new version of projects (beta).